Some Compliance API requests fail because of the state a resource is in at that moment. Child resources that are still attached are one example, and detaching them resolves that kind of problem. The status code for a clash between a request and the resource's current state is 409 Conflict. The order of steps is to clear the conflict first and send the retry afterward.